The query parameter `user_profile_ids[]` limits which buckets `GET /v1/organizations/external_storage` returns. That Claude Admin API endpoint lists External Storage, the registered buckets used with Enterprise Frontier Safeguards (EFS). The parameter accepts up to 10 user profile IDs, such as `uprof_011CZkZCu8hGbp5mYRQgUmz9`. An empty entry has its own meaning: it matches storage that the calling organization holds itself.